`OfGitHubRepository` is the variant of `anthropic.BetaSessionNewParamsResourceUnion` that mounts a GitHub repository into a Claude Managed Agents session as a session resource. In the Go SDK it points to `anthropic.BetaManagedAgentsGitHubRepositoryResourceParams`, which has `URL` and `AuthorizationToken` as plain strings and `MountPath` wrapped in `anthropic.String`. The entry goes in the `Resources` slice passed to `client.Beta.Sessions.New`.

```go
session, err := client.Beta.Sessions.New(ctx, anthropic.BetaSessionNewParams{
    Agent:         anthropic.BetaSessionNewParamsAgentUnion{OfString: anthropic.String(agent.ID)},
    EnvironmentID: environment.ID,
    VaultIDs:      []string{vault.ID},
    Resources: []anthropic.BetaSessionNewParamsResourceUnion{{
        OfGitHubRepository: &anthropic.BetaManagedAgentsGitHubRepositoryResourceParams{
            URL:                "https://github.com/org/repo",
            MountPath:          anthropic.String("/workspace/repo"),
            AuthorizationToken: "ghp_your_github_token",
        },
    }},
})
```